**I built a spawn-helper tool with no limit, and my logs show it almost never fires. Did I wire it wrong?**

Possibly not, since Anthropic saw the same pattern on the Claude API. A Claude Opus 5.5 lead agent at `medium` effort had a tool to start helpers of the same model, with no cap on their number. In the baseline, without the time-matters sentence or elapsed-time clock that the experiment was testing, the lead started a helper in 5 of 300 attempts on DRACO (deep-research tasks), 13 of 1,479 on HLE (Humanity's Last Exam), and none of 280 on an internal physics set.

As a result, Anthropic's team figures from those runs mostly show the lead working alone, with the team's own instructions and tools.